On models with preserved thinking, the Claude API treats three kinds of edits alike: edits to the tools, to the system prompt, and to an earlier message. Any one of them invalidates the thinking blocks positioned after the edit. If a later request sends those invalidated blocks back, the API can respond with a 400 error. When instructions or tools need to change during a conversation, append a message that makes the change and leave the existing content as it was.